Signature verification for an Access Transparency log checkpoint (beta, Compliance API) differs for new and saved checkpoints. A newly fetched one needs a valid signature from every required key, meaning each key selected from the Published key fingerprints table for the fetch date. For each key, locate the signature line named for your origin whose first 4 decoded bytes equal `key_hash`, then verify the rest of the bytes using that key's `public_key`. A checkpoint you saved on an earlier run passes with just one valid signature, from a key that was signing when you saved it.